**Picking a model for a hard refactor**

Arjun has to untangle payment logic that is spread across a dozen services, and he also has an intermittent bug that nobody has been able to explain. He opens Claude Code unsure which model to begin with.

Opus is the recommended starting point in Claude Code for most coding, including features, debugging, refactors, and architecture calls. It brings deeper reasoning to harder problems such as large cross-cutting refactors, difficult debugging, and architectural decisions, which describes both of Arjun's jobs. He can select it with `/model`, which also shows the exact names and versions available to his account.

The trade-off is consumption: Opus uses meaningfully more of his quota. Once the difficult parts are solved and only routine work remains, he should consider switching to Sonnet.